Prompts written for an older Claude model may need rework once an app switches to a newer one. The rework can be measured: keep one eval fixed, try a change, rerun, and compare scores. Picking those changes without knowing what the new model breaks or does differently leaves out information the migration depends on, so each proposal should take both into account. This measured retuning is the model-migration use of `/claude-api hillclimb`.